**Our team wants to keep and share visualizations from our MotherDuck warehouse through Claude. Which tools cover that, and how many are there?**

There are seven. The MotherDuck integration in the Claude marketplace calls its interactive visualizations Dives, and these are the tools it has for them:

- `get_dive_guide`
- `save_dive`
- `read_dive`
- `update_dive`
- `delete_dive`
- `list_dives`
- `share_dive_data`

The names span saving, reading, updating, deleting, listing and sharing, plus a guide. According to the MotherDuck listing, Dives let you save and share answers with your team, and they stay up to date with your latest data.